An agency inquiry has wrapped up, and Dolores, a paralegal at a mid-size firm, wants it off the working list without losing the file. The matter-workspace skill in the regulatory-legal plugin (Anthropic's claude-for-legal repository) handles this with `/regulatory-legal:matter-workspace close <slug>`, where the slug is the engagement's short name.

Claude is told to work in four steps. It confirms that `matters/<slug>/` exists. It appends a "Closed" entry with today's date to `matters/<slug>/history.md`, the matter's event log. It moves `matters/<slug>/` to `matters/_archived/<slug>/`, so the files are archived rather than deleted. The last step applies only when the closed matter was the active one: Claude sets the `Active matter:` line in the practice-level CLAUDE.md to `none — practice-level context only`. If Dolores closes some other matter, that reset does not apply.